When a member leaves a Claude Enterprise organization or deletes their Claude Academy data, the enrollment (that member's record in a course) drops out of the Admin API list, and a changes-only read gives no notice of it. Three other events may go unseen in such a read: a member rejoining the organization, a changed email address, and a changed course title. These are limits of `updated_at_gte`, the filter on the Claude Academy enrollments endpoint that lists enrollments changed since a timestamp.